**Q: Token counting in anthropic-sdk-go. Is there a method, or do I estimate?**

There is a method: `client.Messages.CountTokens`. The Anthropic Go SDK places it on the `Messages` service, beside `client.Messages.New`, and it sends POST /v1/messages/count_tokens.

Token counting has its own types on both sides of the call. The request is an `anthropic.MessageCountTokensParams`, which differs from the `anthropic.MessageNewParams` type that creates a message. The response is an `*anthropic.MessageTokensCount`, returned together with an `error`.

```go
client.Messages.CountTokens(ctx context.Context, params anthropic.MessageCountTokensParams) (*anthropic.MessageTokensCount, error)
```

In use:

```go
// params is an anthropic.MessageCountTokensParams
count, err := client.Messages.CountTokens(ctx, params)
if err != nil {
	return err
}
// count is an *anthropic.MessageTokensCount
```